Inside a recipe app, a unit converter written years ago throws `new Error("Unknown unit: smidgen")` whenever it meets a measure it cannot handle. The developer is now wrapping it as a tool for Claude with the Anthropic TypeScript SDK and wonders what becomes of those old exceptions if they are left alone.

The SDK covers this case. When a tool's `run` function, which the beta `client.beta.messages.toolRunner()` method calls with the model's inputs, throws a plain `Error`, the error's message is converted to a text content block.

```typescript
const convertTool = betaZodTool({
  name: "convert_units",
  inputSchema: z.object({ amount: z.string() }),
  description: "Convert a recipe amount to metric",
  run: (input) => convertToMetric(input.amount) // app code; may throw Error
});
```

Here the block would read "Unknown unit: smidgen". For errors written deliberately for the model, the SDK's dedicated class is `ToolError`, from `@anthropic-ai/sdk/resources/beta/messages`, which must be given a string or text blocks.